An engineer coming on call needs to know what happened during the past week and which issues remain open. That handoff can be assembled from the week's alert threads in the on-call channel and posted on a fixed schedule, such as each Monday. To get it, ask Claude Tag for a scheduled routine, and keep a time zone in the message that requests it.